**Q: Honestly, I freeze when starting a new project, and writing tests bores me. Would JetBrains' coding agent help with everyday stuff like that?**

Anthropic's customer case study on JetBrains describes Junie, the company's coding agent, as addressing both. For new projects, Junie can help minimize "blank page syndrome," the fear of not knowing where to begin, by generating initial scaffolding so that developers start working faster. For testing, it automatically writes, runs, and corrects tests. The case study also names a benefit for routine tasks: Junie automates repetitive work across multiple files while developers focus on more creative aspects of development. Junie is integrated into JetBrains IDEs (integrated development environments).